Which record should win when they disagree? A developer at a crowdfunding platform plans to treat the event log as the truth and overwrite anything else, on the theory that a log captures everything.

In the Compliance API, neither source is complete. The Security posture endpoint returns current results and keeps no history, so an earlier change may be visible only in the Activity Feed. The Activity Feed has gaps of its own. It can deliver an activity late, and it does not record every change. An attestation (a sign-off on a security control) can therefore be older than the feed's first activity for that control. In rare cases a change has no activity at all.

Because each side can show a change that the other does not, the developer compares the stored activities with the endpoint's results once a day rather than trusting one side.